**List Compliance Role Permissions covers the present**

List Compliance Role Permissions, part of the Claude Compliance API, shows the permissions currently granted to a role. Historical questions go elsewhere. Past role assignments and permission changes are audited through the Activity Feed, filtered on role-based access control (RBAC) activity types. `rbac_role_assigned` and `rbac_role_permission_added` are two examples of those types, not the complete set.